**Worked example: a math teacher probes versatility and reasoning**

A teacher who has taught fractions for years tries "Testing the edges," an exercise from Claude Academy's AI Fluency for K-12 Educators course. The exercise consists of three quick tests in a chat with Claude: versatility, hallucination, and knowledge cutoff plus reasoning. Fractions suit the purpose because she knows the topic cold and would catch a mistake at once. This example follows the versatility test and the reasoning check.

Versatility across tasks is one of the current capabilities of generative AI, along with conversational awareness and the ability to connect with external tools. To test it, she writes:

> Explain fractions three ways in one response: for a 2nd grader, for a 7th grader, and for a new teacher.

She reads the three versions and notes whether each shift in audience landed. The exercise then calls for pushing on the trickiest part of the topic, which for her is division:

> Now explain why dividing by a fraction can give a larger number.

For the reasoning check, she asks Claude to clear up a common misconception:

> Students often think 1/8 is bigger than 1/4 because 8 is bigger than 4. Clear this up.

She grades the reply against one question. A response that only says 1/4 is larger has restated the fact. A response that addresses why students read the bigger denominator as a bigger amount has tackled the real confusion. She jots down which kind she received.